**Review threads stay out of the browser's reach**

A browser has no way to address the review threads directly, because those threads exist inside sessions that belong to the planner agent. Consistent with that, the app's session check admits only sessions of the planner recorded in `claude-lock.json`, and the second agent's ID is never accepted. That second agent is the reviewer in the road trip planner, the Claude Managed Agents quickstart in Anthropic's `claude-quickstarts` repository.